**The Claude Platform "Model deprecations" page**

"Model deprecations", at https://platform.claude.com/docs/en/about-claude/model-deprecations, is where Anthropic publishes two things for every Claude model: its lifecycle status and its retirement commitment. Claude Mythos 5.1 shows what those values look like. Its status is Active (verification required), and its retirement is set for not sooner than September 1, 2027. The page's coverage extends to all Claude models, so it serves as the lookup for any model that an application uses.